**`/competitive-analysis`, research-agent demo: what's under Market Position?**

Four points. Market Position is the third section of the analysis framework used by the `/competitive-analysis` slash command, which belongs to the research-agent demo in Anthropic's anthropics/claude-agent-sdk-demos repository. For the company or product you name, it asks the agent to cover:

- Market share estimates
- Key competitors
- Competitive advantages (moats)
- Weaknesses and vulnerabilities

"Moats" is the prompt's parenthetical shorthand for competitive advantages. The section looks at both sides of a company's standing, its advantages as well as its weak points, and it asks for market share as estimates.